`prefix_diff.py` is a script for preserved-thinking migration that compares captured Claude API requests. For on-demand compaction (beta `compact-2026-09-04`), it checks the turns kept after the `compaction` summary block only when that block is an `assistant` message of its own. The API also accepts the block as the first content block of the first kept message, but the script does not check kept turns in that form. It makes the comparison against the earlier request by aligning on a kept thinking block that both requests carry.